Filtering a Claude Code usage export for the word `subscription` will not produce a report of claude.ai plan activity. All rows, whether marked `api` or `subscription`, cover usage that was authenticated against the Claude Console organization, while usage from subscription-plan sign-ins goes to the user's claude.ai organization and is left out. The field carrying those two values is `customer_type`, the customer account type dimension in Claude Code Analytics API records.